**Questions and answers on Claude Messages API stop handling in tool loops**

*My request passes `stop_sequences=["END", "STOP"]`. How do I learn which string halted the output?*
Check that `stop_reason` equals `"stop_sequence"`, which signals that Claude reached one of your custom strings. Then read `response.stop_sequence` in the Python SDK for the specific match.

*Does my loop have to spot a server tool call that hasn't run yet?*
No. A server tool is one the API runs, and it can be left waiting when Claude also calls a tool that your code runs. A loop needs no detection if, on each `tool_use` stop, it returns the content unchanged, replies with only `tool_result` blocks and reuses the same `tools`. Store the first response, your results message and the next response separately and in order.

*Can I trim `tools` on the follow-up request?*
Not the waiting tool. Leaving out a pending web search returns a 400 `invalid_request_error` containing ``but no `web_search` tool was provided``.

*What if I skip one result, or put a note ahead of the results?*
Both fail with a 400 whose message includes `` `tool_use` ids were found without `tool_result` blocks immediately after ``.

*A `tool_use` block has a `caller` field naming a `code_execution` block. What is happening?*
That is programmatic tool calling: code running in the `code_execution` tool made the call and is now paused. Return the `tool_result` blocks together with the `id` from the response's `container` field, and execution picks up where it stopped. More rounds of calls may follow before the code completes and the `code_execution` result block arrives.